A research team lead has an analyst covering a company that reported overnight, and she wants to know how much time remains once the analysis and charts are finished. The earnings-analysis skill, part of the earnings-reviewer agent plugin in Anthropic's anthropics/financial-services GitHub repository, answers this in its workflow reference. Two phases close the process. Phase 4, Report Creation, is budgeted at 2-3 hours and covers Step 13 (creating the DOCX report) and Step 14 (the optional update of an XLS model). Phase 5, Quality Check & Delivery, is budgeted at 30 minutes and covers Step 15 (the quality checklist) and Step 16 (delivering the report). She should plan for the writing to take most of the remaining time, with a shorter review and handoff at the end. The repository stages such output for human sign-off.